The Windsor.ai Ads and Marketing Data plugin carries a second description in its Claude marketplace listing, this one focused on Claude Code: "Connect Claude Code to 325+ business data sources via Windsor.ai." It says users can query marketing, sales, CRM (customer relationship management), ecommerce, finance and analytics data directly from the terminal, drawing on Google Ads, Meta, HubSpot, Salesforce, Shopify, Stripe and hundreds more. Elsewhere the same listing gives Windsor.ai's total as 350+ sources.